**Compaction support across two C# SDK releases**

Compaction reached the Anthropic C# SDK in two steps during September 2026. At the API level, release 12.48.0 on 2026-09-15 brought signed compaction blocks and a parameter named `compaction`, both as beta features. For code built on the tool runner, release 12.49.0 on 2026-09-18 brought a way to compact ahead of the next turn, through this method:

```csharp
CompactBeforeNextTurn()
```